On Monday morning a platform administrator rolls out a policy change, and the team's code-review service, built on the TypeScript Agent SDK, stops launching Claude Code. She needs to know whether her policy is faulty or simply isn't reaching the machines.

The result message's `startup_failure_reason` field (Agent SDK v0.3.274 or later) separates these cases. With `CLAUDE_CODE_STARTUP_FAILURE_RESULTS` set to `1` in the `env` option, the service receives that result for every reason.

`managed_settings_invalid` covers three situations: the managed policy settings couldn't be read, the organization pin (which limits sign-ins to allowed organizations) names no organization, or managed model restrictions leave no permitted model for the Default option. `remote_settings_required_unavailable` means managed settings that the organization requires couldn't be loaded. The same result's `errors` array carries the failure message, which she can read alongside the value.